**Q: To track end-of-life dates I've been opening each Claude model's page one by one. Surely I have to, since nothing collects them?**

Something does. The Model deprecations page, https://platform.claude.com/docs/en/about-claude/model-deprecations, covers every Claude model, and it publishes lifecycle status and retirement commitments together. One visit therefore shows both where a model stands now and what has been committed about its retirement. Claude Opus 5.5 illustrates why the two pieces belong side by side: its status is "Active (legacy)", meaning it is still available although Claude Opus 5.6 is the current Opus model, and its retirement is set for not sooner than September 22, 2027.